**Where do I see the invitations we've sent?**

*I looped over `client.beta.organization.users.list()` hoping to review invitations to our Anthropic org. I assumed invites were handled along with members. Wrong place?*

Wrong place, yes. The Admin API keeps invites apart from members. `users` is the resource for organization members, and invites have their own path, `/v1/organizations/invites`, with three operations: `create`, `list` and `delete`. In the Python SDK the accessor is `client.beta.organization.invites`:

```python
for invite in client.beta.organization.invites.list():
    print(invite)
```

From a terminal, the `ant` CLI offers the same three operations, for example `ant beta:organization:invites list`. On that CLI list, `--limit` caps the number of results, unlike most `ant` list commands, where it sets the page size. The verb for an invite is `delete`, whereas a member is taken out with `remove`.